A developer at a managed-services firm, Rafael, gets a request from a client: show the meeting-room configuration held at the account level, and allow changes to it. He already knows the permission for one room's settings and asks whether the account level has its own.

It does, according to `granular-scopes.md`, the reference in the partner-built Zoom plugin from Anthropic's knowledge-work-plugins repository that maps Zoom API endpoints to granular OAuth scopes (per-endpoint permission strings). The Zoom Rooms Account settings endpoints use the resource `account_settings`:

| Endpoint | Scopes |
|---|---|
| Get Zoom Room account settings | `zoom_rooms:read:account_settings:admin`, `zoom_rooms:read:account_settings:master` |
| Update Zoom Room account settings | `zoom_rooms:update:account_settings:admin`, `zoom_rooms:update:account_settings:master` |

Getting the settings takes the `read` action, updating them takes `update`, and both have `:admin` and `:master` variants. The per-room endpoints that Rafael knew use `room_settings` instead.